**When a skill file from an MCP server fails verification**

A host may read a skill file and find that it no longer matches the entry it holds, for example because the server's copy changed. Using that content anyway is forbidden by the MCP Skills extension. To recover from the outdated metadata, the host asks the server for a current entry, passing the skill's URI (such as `skill://code-review/SKILL.md`) in `params.uri`. The method for this refresh is `skills/get`, which every server declaring the extension has to implement.